**Q: Claude for Manufacturing's setup found a clock skew between two of our systems, but I'm certain our time config is correct. What happens now?**

The plugin's `onboarding` skill tells Claude to report the skew and not override. The offset self-check in Step 4 cross-checks an event shared between sources, and the skill treats a real clock drift as a finding worth surfacing to the plant's IT.

A different case arises when no shared event exists to test the offset against. Then the skill has Claude record the config as declared but unverified and put it on the gaps list, which names each missing item, the skills it affects and how each one degrades.